Because opting in reaches everything an AWS account sends to the models in AWS's program, Amazon Bedrock zero data retention (ZDR) for your customers calls for splitting traffic by account. Eligible customers belong in the opted-in account. Customers who aren't eligible, plus your internal Claude usage, belong in another account that stays out of the program. Keep in mind that the program's models might be fewer than those in your terms. One existing setup disqualifies an account as the ZDR choice: already serving end customers with Enterprise Frontier Safeguards.